**What does "top-level" mean for search results?**

*The term keeps coming up for Claude's citable search results. Is it a new request parameter next to `messages`?*

It refers to placement inside a message. Top-level search results are `search_result` blocks that sit straight in the `content` array of a user message, with no tool result wrapped around them. You define no tool, and no tool call takes place.

```json
{
  "role": "user",
  "content": [
    {
      "type": "search_result",
      "source": "https://docs.company.com/quickstart",
      "title": "Getting Started Guide",
      "content": [{ "type": "text", "text": "Generate an API key from the dashboard." }],
      "citations": { "enabled": true }
    },
    { "type": "text", "text": "Where do I get an API key?" }
  ]
}
```

This placement works in the Messages API. Managed Agents is stricter and accepts `search_result` blocks only in tool results.